For months, an animation studio's artists have asked Claude about render-queue jobs over a link secured by the studio's own certificate authority (CA). Now a setup run fails with `the CA that you supply is not usable`, and the message shows that the CA can't issue a server certificate for its full 90 days.

With an MCP tunnel in Claude Enterprise, this case calls for the procedure to replace your own CA. If the refused CA is the one in use, the studio revokes nothing at this stage, since revoking it would make requests fail immediately.

Any other refusal that takes a new CA is handled differently: the new CA is added to the tunnel before it is supplied to setup. On a first install, the team repeats the **Your own CA** step of the Helm or Docker Compose certificate setup with the new CA.